TARA is an AI road appraisal tool that a transport engineer in Kampala built with Claude Code. It takes dashcam footage as its input and produces a complete economic appraisal of a road. The tool was the subject of a Code with Claude session whose title, as given in the session's page address on claude.com, is "How I used Claude Code to build an AI road appraisal tool."